Answers from the Enterprise Search plugin in the Claude marketplace carry two additions beyond the synthesized text itself. One is source attribution, which credits the sources behind the answer. The other is confidence scoring, which the plugin's listing says is based on two factors, freshness and authority. Both accompany the single answer that Claude builds from searches across a company's connected tools.